**Q: I'm on the Pro plan using Sonnet 4.6 in Claude Code. The default effort is medium, right?**

It was `medium` until Claude Code 2.1.117. That release, dated April 22, 2026, changed the default effort level from `medium` to `high` for Pro and Max subscribers on two models: Opus 4.6 and Sonnet 4.6. The change was stated for those plans and those models only.

The default is a starting point that you can adjust. The `/effort` command tunes speed against intelligence, and Claude Code 2.1.111 (April 16, 2026) made it open an interactive slider when called without arguments, with arrow keys to move between levels and Enter to confirm.